**Configuration review: where the files and the running session disagree**

A reviewer read a teammate's Claude Code setup alongside the warnings that it had printed, and left these comments.

**On the team's skills.** "The repository contains skills, commands and agents, yet the log shows `Skills, commands and agents from ... were not loaded: that repository isn't trusted yet`. Don't count on any of them until the repository is trusted."

**On the rule you switched off.** "Claude Code answered `Turned off <rule> for now, but couldn't delete it from the settings file`. It is off only for now and still written down. Please take it out of the settings file that lists it."

**On yesterday's change.** "You saw `Make this change again later: <path> could not be updated, so it applies to this session only`. That change ended with the session, so it has to be made again."

**On the hooks in managed settings, the organization's settings for Claude Code.** "The warning was `Managed settings contain invalid entries, including PreToolUse/PermissionRequest hooks that are NOT loaded; fix or remove each entry:`. Those `PreToolUse` and `PermissionRequest` hooks are present in the settings but were never loaded. Each entry in the list must be corrected or deleted."

**On a broader failure to watch for.** "If you ever get `Managed settings document could not be parsed as a JSON object; none of its settings are in effect. Fix or remove it.`, the damage isn't limited to a few entries. Nothing in the document applies until someone repairs it, and the alternative is removing it."